A developer on an operations team needs his app to do three things: pass a user's chat text to an agent, tell the agent what result is wanted, and let a person approve a tool call that is held for confirmation. In the Deal Desk `solution/` app, workshop sample code in Anthropic's anthropics/cwc-workshops repository, all three go through one Claude Managed Agents call, `events.send`, with different event types.

`app/api/steer/[id]/route.ts` sends `user.message` and `user.define_outcome` events. `app/api/confirm/[id]/route.ts` sends `user.tool_confirmation` events.

The steer route carries chat messages and the outcomes that the Deal Desk UI lets a user define inline. The confirm route backs the UI's confirmation of gated tool calls. He opens the steer route for his first two needs and the confirm route for the third.